Subtitle files for a long documentary series run to enormous lengths, and a localization company's Claude agent has to open them to fix timing notes and typos. The developer wants a say in how much text comes back each time the agent views one of these files.

The text editor tool version `text_editor_20250728` has a setting for this. Anthropic released it on July 28, 2025. The update fixed some issues from previous versions and added an optional parameter, `max_characters`, which controls the truncation length when viewing large files.

The developer switches the agent to `text_editor_20250728` and sets `max_characters` to the length at which a viewed subtitle file should be cut off. Because the parameter is optional, the company's other agents, which handle only short files, can adopt the same tool version for its fixes and leave `max_characters` unset.